`/pipeline-report` is one of four slash commands in Windsor.ai for CRM, a plugin listed in the Claude marketplace. It produces a pipeline report for a customer relationship management (CRM) system, broken down by stage, value and owner. The report can be drawn from HubSpot, Salesforce, Pipedrive, GoHighLevel, Zoho or ActiveCampaign.